**The values file changed, but the cluster didn't**

An operator at a podcast-editing service wants agents to receive transcripts and return show notes as files. She set `sandbox.files.enabled` to `true` in the sandbox values files of two self-hosted Claude Managed Agents environments on Kubernetes, committed the edit, and saw no difference.

File copying for the Files API, in preview on self-hosted servers, has one more step: upgrading the sandbox chart. Run the command from the top directory of the running release's archive, once per environment, and supply that environment's Helm release name, namespace, values files, and any `--set` options it uses. For a release named `cma` in the namespace `cma`, the command is:

```bash
helm upgrade cma kubernetes/chart --namespace cma -f cma-values.yaml --wait
```

Her second environment needs its own run with its own names. Afterward she should test with a new session, since sessions that already have a sandbox don't get copying.